To enforce a naming convention, a developer at a parking-payments company writes a tool that lists every workspace in the Claude Platform organization and prefixes each name with a department code. Two things go wrong. The built-in space that existed from day one is missing from the list, and when she supplies its ID by hand, the rename is refused.

Both results are how the default workspace behaves. List Workspaces returns it only when the request passes this parameter:

```
include_default=true
```

Its `wrkspc_` ID is accepted by Get Workspace and by Update Workspace, so the ID she typed is valid. The refusal concerns the name: the default workspace cannot be renamed, and Update Workspace rejects a new name for it. Her tool should pass `include_default=true` when it needs a complete list and leave the default workspace out of the renaming step.